**Comparison: common display sizes against Claude's two image tiers**

Screenshots for Claude's computer use tool must fit limits that vary by model.

- **High-resolution tier:** Claude Opus 4.7 and later, including every model that supports `computer_toolset_20260801`. The caps are a 2,576-pixel long edge and 4,784 visual tokens (approximately 3.75 megapixels), where visual tokens equal `⌈width / 28⌉ × ⌈height / 28⌉`. Size to the token figure instead of a pixel total.
- **Earlier models:** a 1,568-pixel long edge and approximately 1.15 megapixels. In Python the scale factor is `min(1.0, 1568 / long_edge, math.sqrt(1_150_000 / total_pixels))`.

| Display | Suited to | Visual tokens (cap 4,784) | Earlier-model scale |
| --- | --- | --- | --- |
| 1024x768 | General desktop tasks | 37 × 28 = 1,036 | 1.0 |
| 1280x720 | General desktop tasks | 46 × 26 = 1,196 | 1.0 |
| 1280x800 | Web applications | 46 × 29 = 1,334 | 1.0 |
| 1366x768 | Web applications | 49 × 28 = 1,372 | 1.0 |
| 1920x1080 | Highest size before performance issues are a concern | 69 × 39 = 2,691 | about 0.745 |

The four recommended sizes pass both tiers with no resizing. The `1.0` in the formula is why they are left as they are and never enlarged.

At 1920x1080 the tiers part ways. A high-resolution model takes the image whole, while an earlier model needs it reduced to 1429x804, because the pixel-total term (about 0.745) is smaller than the long-edge term (about 0.817).

Fitting the high-resolution caps is not a reason to go bigger. Avoid resolutions above 1920x1080 to prevent performance issues, and where a higher resolution is used anyway, make sure coordinates are scaled accurately.